**Searches that appear to do nothing in Claude Code**

Search calls that show up in a Claude Code conversation having done nothing are what a session displays while its search allowance is used up. In that state, Claude receives an instruction from Claude Code: carry on with what has been gathered so far, and mention this in the answer. The cause is the limit on WebSearch calls.